To give an agent in an existing Claude Managed Agents session a question or a task from Python, wrap the text in a `{"type": "text", "text": ...}` block and put that block in the `content` of a `user.message` event. The call must carry the beta value `managed-agents-2026-04-01`. The Anthropic SDK method that accepts the session's ID and the list of events is `client.beta.sessions.events.send`.

```python
import anthropic

client = anthropic.Anthropic()
BETAS = ["managed-agents-2026-04-01"]

# session comes from client.beta.sessions.create(...)
client.beta.sessions.events.send(
    session.id,
    events=[{"type": "user.message", "content": [{"type": "text", "text": "..."}]}],
    betas=BETAS,
)
```